**Textbook passage: three ways a Claude spend report can be incomplete**

A figure from the Usage and Cost Analytics API, which reports an organization's Claude tokens and costs, describes an application only when the report's boundary matches the application's. The boundaries can differ in three ways.

*The traffic may lie outside the report.* The API's documentation page names no traffic from Microsoft Foundry, Vertex AI or Amazon Bedrock. A team whose code targets one of them should first establish whether those requests appear in an organization whose usage reports it holds a credential for. Failing that, two substitutes exist: the `usage` objects recorded in the application's logs, and the billing view that the platform provides.

*The report may hold only part of the traffic.* Claude Platform on AWS scopes each analytics request to one region's workspaces. For an application deployed in three regions, a complete total takes three queries and a sum. Any one of them alone understates the spend.

*The report may hold more than the traffic.* Projects that authenticate with a common API key appear as one blended stream. The project's current spend is then unattributable, and so is the drop expected once an optimization goes live. The remedy is structural and comes before measurement: each project receives its own API key or workspace.

The third case also affects priorities. The amount of optimization work a project deserves, and where that work goes, depends on the spend of the project under audit rather than on the organization-wide mix.